**Timeline of a funding-digest run, from request to round details**

The funding-digest skill of the S&P Global plugin summarizes recent funding rounds on one slide. Its early stages run in this order.

**Stage 1: coverage and period.** For a returning user, Claude checks conversation history for a watchlist of sectors or companies and uses it. A new user is asked for one or more sectors, optional specific companies and a time period, which defaults to the last 7 days. Exact `start_date` and `end_date` values are calculated from the period.

**Stage 2: seeding.** Each sector's universe, the set of companies to cover, starts with seed companies from domain knowledge, guided by `references/sector-seeds.md`.

**Stage 3: pre-validation.** All seeds are checked with `get_info_from_identifiers`.

**Stage 4: expansion.** Only the seeds that resolved and are operating feed `get_competitors_from_identifiers(identifiers=[resolved_seeds], competitor_source="all")`.

**Stage 5: second validation.** The new competitors go through `get_info_from_identifiers`. Those whose `simple_industry` matches the target sector are kept, while unresolved names and subsidiaries are removed.

**Stage 6: extraction.** After rounds are pulled and enriched, each one yields its amount raised, round type (such as Series A, B or C), lead investors, advisors, security terms, announcement and close dates, and pre-money and post-money valuations where disclosed. The pricing trend is recorded as up-round, down-round or flat, and the `transaction_id` is kept for the Capital IQ deal link.